**Q: How do I add my tool to `EnvironmentWorker` and keep the built-in ones too?**

Return both from the `tools` factory. In Claude Managed Agents self-hosted sandboxes (beta), the SDK worker takes custom tool implementations through that factory, which Go names `ToolsFunc`. In Python it is a function of `env` that unpacks the built-in toolset and appends your tool:

```python
from anthropic import beta_async_tool
from anthropic.lib.tools.agent_toolset import beta_agent_toolset_20260401


@beta_async_tool
async def get_order_status(order_id: str) -> str:
    """Look up an order in the internal fulfillment system by order ID."""
    return f"Order {order_id}: shipped"


tools = lambda env: [*beta_agent_toolset_20260401(env), get_order_status]
```

Pass that factory as `tools=` when you construct `EnvironmentWorker`, a class found only in the Python, TypeScript and Go SDKs. The agent also needs a `custom` entry in its own `tools` with the name `get_order_status`.